A workspace with the safeguards turned on comes only after three earlier tasks. First the company agrees to the terms, then it confirms in the Claude Console that its organization has access, and then it connects a bucket. Creating the workspace follows as step 4. Together these open the setup for offering Enterprise Frontier Safeguards (EFS) to customers on Claude Platform; companies offering EFS on Amazon Bedrock don't use this sequence and have their own instead.